**Path parameters of Get Service Account Workspace Member**

Get Service Account Workspace Member, a beta organization endpoint of the Claude API, takes two path parameters, and both are strings:

- `workspace_id` is the ID of the workspace.
- `service_account_id` is the ID of the service account.

They appear in that order in the URL:

```
GET /v1/organizations/workspaces/{workspace_id}/service_accounts/{service_account_id}
```

Together the two values identify which service account's membership, in which workspace, the endpoint should return.